**Q: Shift-click or ctrl-click with the beta Messages API browser tools: possible?**

Yes, through the optional `modifiers` string on `left_click` and `right_click`. It names a modifier key chord, one or more keys held for the duration of the action, such as "shift", "ctrl+shift" or "cmd+alt". Both tools click either at a viewport coordinate or on an element by reference. Their `target` is a `BetaBrowserClickTarget`, which allows those two forms, and each tool also accepts an optional `tab_id`. This `input` for `left_click` holds shift while clicking an element whose reference came from `read_page` or `find`:

```json
{
  "target": { "type": "ref", "ref": "ref_7" },
  "modifiers": "shift"
}
```